Memories in the beta Bedrock API of the Claude Platform are addressed inside a memory store, so every path includes `{memory_store_id}`. The `/memories` collection takes `POST` to create a memory and `GET` to list memories. With `{memory_id}` appended, `GET` retrieves a memory, `POST` updates it and `DELETE` deletes it.

```
POST   /anthropic/v1/memory_stores/{memory_store_id}/memories
GET    /anthropic/v1/memory_stores/{memory_store_id}/memories
GET    /anthropic/v1/memory_stores/{memory_store_id}/memories/{memory_id}
POST   /anthropic/v1/memory_stores/{memory_store_id}/memories/{memory_id}
DELETE /anthropic/v1/memory_stores/{memory_store_id}/memories/{memory_id}
```